Where a small business owner's homemade CRM should live is a question Claude is meant to put to the owner a single time and not raise again. If nothing is connected, a local file does the job. An owner already working in Notion can keep it there, accepting that Notion handles notes better and numbers worse. The default is a spreadsheet in Google Sheets or Excel, since any owner can open one, share it and carry it away. These placement rules belong to the lightweight CRM in crm-autopilot, a skill in Anthropic's Small Business plugin.